**Withdrawing a Claude Console invitation**

An invitation sent to the wrong email address can be taken back, provided an organization Admin does it. In the Claude Console, the steps are:

1. Open platform.claude.com/settings/members and locate the invited user, who carries a "Pending" badge.
2. Click the trash can icon at the right of that user's listing.
3. Confirm the action with the "Revoke" button in the modal titled "Revoke invitation?"

Clicking the icon is followed by this confirmation step, so both clicks are part of revoking the invitation.